An engineer inherits a legal-intake chatbot from a contractor who has moved on. The handover notes list four Claude models, and nobody on the team knows which ones are safe to keep calling. Her first idea is to ping each model once a week and log any errors.

A working call shows only that a model answers today. The Model deprecations page, at https://platform.claude.com/docs/en/about-claude/model-deprecations, gives the lifecycle status and the retirement commitment for every Claude model, so all four entries in her notes can be looked up there in one sitting.

One of the four is Claude Opus 5 (`claude-opus-5`). Its status is Active (legacy), and its retirement is set for not sooner than July 24, 2027. It remains available, though Anthropic suggests considering a migration to Claude Opus 5.6, the current Opus model.